**Nothing to click when you want to test connector sign-up**

Published, **Verified**, one server address, and **Authentication requirement** set to **Always required**: if your Claude connector's listing misses any of these, the Claude Console may not show the connector or its test button. Your account matters too, since it needs both the Console Admin role and a role that manages the listing. Finally, look for a form that Claude shows before connecting, like a server URL field, a region picker, or another required field. Such a form causes the same Console problem and suppresses the beta **Continue with Claude** dialog box.